# Code review: a cost panel that adds up threads

**Context.** This Python change adds a cost panel for multiagent sessions in Claude Managed Agents (beta, header `managed-agents-2026-04-01`). Each `usage` argument is a parsed JSON object.

```python
def session_cost_cents(thread_usages):
    return sum(int(u["list_cost"]["amount"]) for u in thread_usages)
```

A timer calls this function after refetching every thread.

**Comment 1: the sum is the wrong total.** Reading `list_cost` from a thread is valid, because every session thread has a `usage` object of its own with `list_cost` and `active_seconds`. The addition is the bug. Thread figures are rounded one by one, and none of them includes the session's running-time cost, so the result won't match the session's `list_cost` exactly. Display the session's number, which is authoritative:

```python
def session_cost_cents(session_usage):
    return int(session_usage["list_cost"]["amount"])
```

The amount is a whole number of cents in a string, so `"187"` means $1.87. Thread values can stay as a breakdown if the panel labels them that way.

**Comment 2: remove the timer.** Polling isn't needed. The `session.usage` event delivers the same cumulative snapshot, both on the session stream and in the event history. It contains the `usage` object, along with the session's `budget` when one is set, so the panel can pass the event's `usage` to the corrected function.

**Comment 3: the Go port.** Field names differ by SDK. Go and C# use `Usage`, `ListCost` and `ActiveSeconds`, while Java and PHP use `listCost` and `activeSeconds`.

**Comment 4: the planned per-agent view.** The follow-up ticket proposes looping over sessions to build totals for each agent. The Usage and Cost Analytics API already offers that breakdown: group by `agent_id` for agents, or by `session_id` for individual sessions.